The handler function passed to `toolrunner.NewBetaToolFromJSONSchema` is where a tool call gets denied under `BetaToolRunner`, the beta tool runner in the Claude API's Go SDK. An approval gate, meaning a check that decides whether the action may proceed, goes first in the handler and the work comes after it. Handlers for a single turn run concurrently, so the gate has to tolerate parallel calls. Here `approved` is the application's own function:

```go
if !approved(input.To) {
    return anthropic.BetaToolResultBlockParamContentUnion{}, fmt.Errorf("denied by the user: %s", input.To)
}
// the work starts only after this check
```